The JSON on the Enterprise Admin Console's **Claude Code** page shares its format with `managed-settings.json` but takes only a fixed list of settings. Claude Code ignores the rest, and a warning under the editor names the ignored ones. Apart from `hooks` and `statusLine`, no setting in this JSON can run a command or grant a permission. Allow rules and the default permission mode don't apply, and no setting can sign in, choose a provider, or choose a model.